**An MCP rule appears in the invalid-settings dialog**

When an interactive Claude Code session opens with an MCP permission rule listed in the invalid-settings dialog, or `claude doctor` reports it, the rule was skipped as the settings file loaded. Three shapes cause this: `mcp__github(repo:x)`, which covers an entire server; `mcp__github__*(repo:x)`, which uses a pattern for the tool; and an MCP allow rule that has parentheses. The accepted shape is a deny or ask rule naming a single tool plus a parameter, supported in settings files from v2.1.352:

```
mcp__github__create_pull_request(repo:acme-private*)
```